When a series is too short or too noisy, Anthropic's Slack analytics agent, built on Claude Tag, has written guidance on when to refuse a forecast. That guidance sits with seasonality assumptions and rules for when and how to fit a simple trend in the data team's forecasting skill, a markdown file of instructions for Claude. Left-censoring, survivorship, the standard cohort definitions and the retention curve template that leadership receives are documented separately, according to the team's August 2026 account, in the cohort and retention analysis skill.